**Why does my prompt hook run when I haven't typed anything?**

*My `UserPromptSubmit` hook logs entries while I'm away from the keyboard. I assumed it only fired on text I type. Bug?*

That is expected. Claude Code runs `UserPromptSubmit` hooks on typed prompts and also in these cases:

* A session-scoped scheduled task fires, which includes each `/loop` iteration.
* A background subagent reports back to the session that started it.
* Another session sends a message to your main conversation.

One more trigger applied before v2.1.328: `command`, `http`, and `mcp_tool` hooks on this event also ran on the output of code that Claude runs in a Code Mode session, when code can run in the background.